**Atlas Embedding and Reranking API: the shape of an embeddings request**

The Atlas Embedding and Reranking API returns Voyage AI embeddings over HTTP. A request to `https://ai.mongodb.com/v1/embeddings` carries two headers, `Content-Type: application/json` and `Authorization: Bearer $VOYAGE_API_KEY`, plus a JSON body with the texts in `input`, the `model` name and an `input_type`.

```bash
curl https://ai.mongodb.com/v1/embeddings \
  -H "Content-Type: application/json" \
  -H "Authorization: Bearer $VOYAGE_API_KEY" \
  -d '{
    "input": ["Sample text 1", "Sample text 2"],
    "model": "voyage-4",
    "input_type": "document"
  }'
```

`VOYAGE_API_KEY` holds a MongoDB Atlas model API key. A key scoped to a geography uses that geography's endpoint.